"Find the slowest queries hitting my production database" is the kind of natural-language request a user can give Claude to reach their database resources. Others are "Show the schema for the users table on the main branch" and "List all databases in my PlanetScale organization". All three are example prompts from the listing of the PlanetScale plugin, and they apply after that plugin has been installed.